**`{"type": "self"}` for one question's reading (Claude Managed Agents, beta)**

A roster whose only entry is `{"type": "self"}` lets an agent delegate to copies of itself. An agent that answers one question at a time may use it when a single question requires reading many sources or files. Workflows are then disabled, and the `system` prompt carries no sentence about starting a workflow run. Only a question spanning hundreds of documents keeps workflows on. The Python SDK argument to `client.beta.agents.create`:

```python
multiagent={"type": "multiagent_20261001",
            "subagents": {"type": "enabled", "predefined_agents": [{"type": "self"}]},
            "workflows": {"type": "disabled"}},
```